Sofia administers servers and set her agent to ask before running shell commands. The run has gone quiet, and she wants to know what it is waiting for and how to reply.

In Claude Managed Agents, a `session.status_idle` event whose `stop_reason.type == "requires_action"` means the session (one run of an agent) needs an answer. Sofia confirms the pending tool call by posting an event to `/v1/sessions/$SESSION_ID/events`, choosing one of the two `result` values:

```
{"type":"user.tool_confirmation","tool_use_id":"<event id>","result":"allow"|"deny","deny_message":"..."}
```

A different event serves custom tools, which are executed by the client, meaning her own code. Their output goes back to the agent as a `user.custom_tool_result` event carrying `custom_tool_use_id` and `content`:

```json
{"type":"user.custom_tool_result","custom_tool_use_id":"<id>","content":[{"type":"text","text":"..."}]}
```

The id field names differ: confirmations use `tool_use_id`, while custom results use `custom_tool_use_id`.